# Code review: a Python transcript reader for local sessions

This function uses the `requests` library to read one page from the Compliance API endpoint `GET /v1/compliance/apps/sessions/local/{session_id}/messages`, which gives Claude Enterprise organizations the transcript of a session that ran on a user's machine.

```python
def read_page(url, headers, params):
    while True:
        r = requests.get(url, headers=headers, params=params, timeout=30)
        if r.status_code in (400, 429):
            time.sleep(5)
            continue
        break
    messages = sorted(r.json()["data"], key=lambda m: m["created_at"])
    for m in messages:
        for block in m["content"]:
            if block["type"] == "tool_use":
                print(block["input"]["file_path"])
```

**The two statuses need separate paths.** On a very large session, a 400 can mean the page is too large to read, and that request must not be retried. If `params` contained `order=desc`, recover by reading from the first page, oldest first, with neither `order` nor `page`. That read needs a timeout of at least 5 minutes, so `timeout=30` is too short.

**The fixed sleep ignores the server.** A 429 whose `error.details.error_code` is `transcript_read_server_busy` is retryable and is unrelated to the organization exceeding a rate limit. Wait the seconds stated in `retry-after`, then send the request unchanged, `page` included.

**Remove the sort.** Messages rebuilt from a single inference call share its `created_at`, so the timestamp does not determine their sequence. Use the returned order. For deduplication, the message `id` is stable while the turn is retained.

**`input` is a string.** Content blocks are `text`, `tool_use` or `tool_result`, and a `tool_use` block holds its `input` as encoded JSON. Decode it only when it is whole:

```python
if block["type"] == "tool_use" and not block["truncated"]:
    args = json.loads(block["input"])
```

A truncated input is cut at a character boundary and gains an explanatory suffix, which breaks the JSON. To read it, refetch with a higher `tool_use_input_max_bytes`.